**What do the searches look like in practice when Claude uses regex tool search?**

On the Claude API, the regex variant of the tool search tool (`tool_search_tool_regex_20251119`, available on Claude 4.5 and later models) has Claude write Python `re.search()` patterns against your tool catalog. Three common shapes are:

* `"weather"` is a bare keyword. It hits tool names and descriptions that contain "weather".
* `"get_.*_data"` uses a wildcard in the middle, so it finds tools such as `get_user_data` and `get_weather_data`.
* `"database.*query|query.*database"` uses alternation to catch the two words in either order.

Claude constructs the patterns itself, so your code doesn't supply them. All of them match case-insensitively and must fit within 200 characters.